**Rejecting hour 99**

During testing at a music school, Aiko sends 99 as the hour to the practice room booking tool, and the server accepts it. She assumed `hour: int` would stop nonsense values.

In the MCP Python SDK, type hints such as `int` check only types, and 99 is a valid integer. Validating inputs is one of four protections the MCP specification requires of every server, so the range has to be stated. Aiko replaces `hour: int` with an annotated type, importing `Annotated` from `typing` and `Field` from `pydantic`. The `ge` value is the minimum and the `le` value is the maximum, so only hours 0 to 23 pass. In version 2 of the SDK:

```python
from typing import Annotated
from pydantic import Field

@mcp.tool(annotations=ToolAnnotations(read_only_hint=True))
async def find_available_rooms(
    day: date, hour: Annotated[int, Field(ge=0, le=23)], people: int = 1
) -> dict[str, Any]:
    """Find rooms that are available for one hour and seat enough people."""
```